A CAD librarian guards a library of proven part models. She learns that Claude may reuse one of them while estimating a new job and worries it will be altered.

In Claude for Manufacturing's rfq-to-quote skill, reuse happens on geometry path `B`, which applies when a line has a drawing plus a different prior part's model. The design step opens the prior model, applies the drawing's changes and saves the result as a new document. The prior model is never overwritten.

Path B has a fallback. When the prior model is unavailable, or the changes are not its parameters, the line falls back to path `C2`. That is the normal case: the line has a drawing, and the model is built from that drawing in a new document. On either path her library file stays as it was, and the resulting model serves only as an internal estimating aid.